**The `event_name` claim in a GitHub Actions federation rule**

`event_name` set to `"push"` limits a Claude Admin API workload identity federation rule to GitHub Actions jobs started by a push. Keep it whenever the rule matches `ref` `refs/heads/main`, because outsiders can start some other events on main. In the Python SDK's `client.beta.organization.federation.rules.create`, the claims inside `match` read:

```python
"claims": {"repository_id": "<repo-id>", "repository_owner_id": "<owner-id>",
           "ref": "refs/heads/main", "event_name": "push"}
```

Every job started by a push to main still satisfies the rule, so the main branch has to be protected.